Hannah, an IT manager at a game studio, delegates Claude's Slack setup to a role held by her producers. She wants to spot any edit that sharply widens or narrows the set of channels that role can touch, and she currently compares screenshots by hand.

The Compliance API gives her the numbers directly. `GET /v1/compliance/activities` returns `ccr_role_channel_assignment_updated` whenever an org owner or admin sets or replaces the list of Slack channels that holders of an RBAC (role-based access control) role may configure through the delegated Claude-in-Slack channel-manage surface. `previous_channel_count` is the number of channels assigned before the write, `channel_count` is the number afterward, and `role_id` names the role. In Python, with `a` as one record:

```python
change = a["channel_count"] - a["previous_channel_count"]
```